Graceful handling of edge cases, error messages that help, and dependencies that are either avoided or clearly written down: these are the expectations for code bundled with a skill in the Agent Skills format. A program that relies on something outside itself is acceptable as long as it documents that dependency plainly; otherwise it should stand on its own. The code in question is what lives in a skill's optional `scripts/` folder, where agents find executables to run.